**Superpowers install count**

Superpowers, a skills library plugin for Claude Code, had an install count displayed on its Claude marketplace listing. The figure shown there was 1,009,371 installs. The same listing describes the plugin as a framework that teaches Claude structured software development methodologies, with skills for work such as test-driven development, systematic debugging and brainstorming.